**Which harness habits break both thinking blocks and caching?**

*We're reviewing our Claude Fable 5.1 agent before launch. What history-handling patterns should I search the codebase for?*

Look for three. The first is a per-turn reminder that gets injected for one request and removed for the next. The second is code that summarizes older turns in place. The third is a system prompt that changes partway through a session.

All three fail the Claude API's prefix check, which accepts a replayed thinking block only when the system prompt, the tool list, and all earlier messages are unchanged. They also cost you twice: the prompt cache becomes invalid from the changed point onward. A failed prefix check might or might not produce a 400 error, so read the code even if your logs look clean.